**Refusal fallbacks with claude-mythos-5 and claude-fable-5 in `ant`**

*Question:* I read that `ant` supports fallbacks when a request is refused. My API provider doesn't support server-side fallbacks, though. Does that leave me with nothing?

*Answer:* No, the same release covered your case. Version 1.11.0 of Anthropic's `ant` CLI (anthropics/anthropic-cli), released on 2026-06-09, added API support for the claude-mythos-5 and claude-fable-5 models, along with support for server-side fallbacks on refusal. It also added client-side fallbacks middleware, intended for API providers that do not support server-side fallbacks. The split is by where the fallback happens: on the server where the provider supports it, and in the client middleware for providers like yours that do not.